**Q: New to this! Does Claude only notice me if I tag it in a PR comment? And where do I see what it did?**

It notices more places than that. In the Claude Code GitHub Action's interactive mode, which applies when the workflow has no `prompt` input, Claude waits for a trigger phrase. The default phrase is `@claude`. It counts in any of these locations:

* a comment on an issue or a pull request
* a pull request review
* the title or body of a newly opened issue

Claude then handles the request that came with the mention. You follow along in the same thread: progress and results show up as a comment on the issue or PR that triggered the run, and Claude updates that comment as the work continues.